**Specification for a "verify totals" button**

*Purpose.* An internal tool displays a Usage and Cost Analytics API report grouped by project and project tag (beta, header `analytics-usage-cost-2026-08-24`). The button tells the user whether the rows agree with the total.

*Baseline.* The total is fetched by repeating the report's request with the group-by values omitted.

*Pass condition.* The figures match, or they differ only in the last few decimal places, which is rounding.

*On a larger gap,* the tool runs these checks in sequence:

1. **Blank rows included?** The sum has to cover rows with no project ID, which have no tag value either, and rows with a project ID but no tag value. Both kinds are expected. The second holds usage from a time when the project had no value for the tag, as with an upgraded project whose tags weren't copied.
2. **Same refresh?** Each response has `data_refreshed_at` next to `data`. Unequal timestamps mean the data refreshed between the two requests, so both are sent again.
3. **All pages read?** With equal timestamps, the tool confirms that no page was skipped.
4. **Retry.** Both requests go out again, since results can shift from one page to the next.

*Rejected idea.* Comparing timestamps across the pages of one report detects nothing, because later pages repeat the timestamp of the first.

*Companion features.* A link applies the filter for usage with no value, so the user sees only rows without a tag value. A hint advises checking back later when a recently changed tag still shows its previous value or none.

*Out of scope.* A `null` `tags.claude_apps` value, in reports that include chat and session tags, is a separate case.